Kofi administers Claude for a chain of hardware stores. His report of security sign-offs shows dates for each entry, but the "who" and "note" columns are empty in every row.

His report calls the Compliance API's security posture endpoint, `GET /v1/compliance/organizations/{organization_id}/security_posture`. A sign-off there is an attestation, which has an `attested_by` field for the person and a `comment` field for the note. Kofi looks at the top level of the response and finds this:

```json
{ "comments_status": "not_permitted" }
```

The value `not_permitted` means that the API key holds neither the `read:compliance_user_data` scope nor the `read:org_audit` scope. In that case every `comment` and every `attested_by` is null, whatever was saved. To get past this status, Kofi needs a key that holds one of the two scopes. Other conditions can still leave either field null.